A developer of a meal-delivery ordering service asked Anthropic to review her connector and has been refreshing her inbox for a verdict.

No email will arrive. For sign-up from your connector, the beta feature that shows a **Continue with Claude** dialog box, Anthropic doesn't email the review result. The status is in the Claude Console: on the live OAuth app's **Settings** tab, under **Connectors**, the connector's row has a **Sign-up with Claude** column.

| Status | Meaning |
| --- | --- |
| **Test link only** | Only the test page shows the dialog box. |
| **In review** | Anthropic is reviewing the connector. |
| **Live** | Users get the dialog box within about 2 hours. |
| **Not approved** | Anthropic support can explain why, and the review can be requested again. |

When the row reads **Live**, she tests from her listing as soon as the dialog box appears.